**Why the connection settings won't accept edits**

A data analyst at a transport agency wants to point Claude Desktop at a different server address. He opens the app's configuration window and finds everything locked. He turns on developer mode, and the window stays locked.

His laptop is a managed device. In a Claude for Government deployment, that happens as soon as the agency's configuration profile sets `bootstrapUrl` (the address that points the app at Claude for Government), `disableDeploymentModeChooser` (which hides the claude.ai sign-in option), or any other key except the few that Claude Desktop exempts.

On a managed device the in-app configuration window is read-only, and the app ignores any configuration that was saved in that window. Developer mode makes no difference to this. The analyst can view the connection there, but he cannot change it.